**What name and beta header do I give Claude's browser tool?**

*My custom tools all have a `name`, and I assumed that something this new sits behind a beta flag. Which values do I use?*

You use neither. The Claude API's browser use tool, which lets Claude operate a browser your application runs, is declared as one entry in `tools` that has no `name` field, and the request needs no beta header:

```json
{"type": "browser_toolset_20260801"}
```

That single entry stands for a toolset, a bundle of member tools such as `navigate` and `read_page`, so you don't declare the members one by one. The confusion about beta status may come from the browser toolset class in the Python and TypeScript SDKs, which is a beta. The tool declaration itself takes no header.